**Published key fingerprints and planned key rotations**

Published key fingerprints, in Anthropic's documentation for the Access Transparency transparency log (beta), is where a planned signing key rotation and its switch date are announced at least 30 days ahead. A verifier of your own that pins the published fingerprints needs the new fingerprint and its switch date before that date arrives. A verifier that holds the key set locally fetches the set again when it meets a signature whose key hash it does not hold.